Suppose a Windows device's policy names an OpenSSH client under each user's `AppData\Local` folder for Claude Desktop's SSH remote sessions (version 4.4212.0 or later), but a user has no `.exe` file at the configured location. The connection fails with the card "Ask your IT team to fix the configured SSH program". An administrator can recognize the missing executable under **View details**: with no `Claude needs:` line on the card, the `ssh:` line displays a path in which `%LOCALAPPDATA%` doesn't appear.